**Claude searches more often than my app needs. What are my levers?**

You have two with the Claude API's web search tool, one soft and one hard. The system prompt is the soft one: on a supported model such as Claude Opus 5.6, it can tell the model to prefer answering directly, or, for the opposite problem, encourage it to search more readily. That steers the behavior. To enforce a limit, set `max_uses` on the tool, which caps how many searches can run in a turn. This Messages API entry in Python allows five:

```python
tools=[{"type": "web_search_20250305", "name": "web_search", "max_uses": 5}]
```

Managed Agents includes web search without `max_uses`, so this cap is a Messages API setting.